How can a coding agent built on the Claude API tell its user where it stands after each tool call without exposing the thinking behind it? Claude produces brief notes between one tool call and the next, reporting its findings so far and the step it takes next. Displayed as a status line, those notes show activity while the reasoning remains out of view. The Claude API calls them progress updates.